List order is preserved when events accompany a Claude Managed Agents session create request: the first entry is handled first. Validation, storage and the assignment of an ID by the server are finished for every entry before the caller receives a response. Content that the send-events endpoint would allow or refuse in an event is allowed or refused here too. This equivalence to posting right after creation describes the `initial_events` field.